**I've worked with regulatory monitoring for years, and I assume this feed watcher triages rather than reading each document end to end. Do I have that right?**

You do. Reading every item in full is listed among the things that the reg-feed-watcher skill, in the regulatory-legal plugin of Anthropic's claude-for-legal repository, does not do. Its job is to classify and enrich. Classifying means assigning each item a materiality tier according to your configured threshold. Enriching means adding, for items above the FYI tier, a one-line summary, a note on why the item might matter to you, a link, and an effective date or comment deadline if applicable. Deep reading is reserved for the items that survive the materiality filter.